**Fixing one issue or listening for many**

A single Sentry issue can be fixed with no webhook at all by passing its short ID, as in `npm run fix -- SHOP-1A`. Catching new issues as they arrive takes `npm run dev`, which listens on `http://localhost:3000/webhooks/sentry`. The manual setup comes first: `ant auth login`, `npm install`, then `./agents/setup.sh`, where `ant apply` builds the agent, environment, and vault before `npm run sentry-login` saves the OAuth credential. Finally, fill in `GITHUB_REPO_URL`, `GITHUB_TOKEN`, and `SENTRY_CLIENT_SECRET` in `.env`. This is the manual path for the sentry-autofix quickstart in anthropics/claude-quickstarts.